**Client-side refusal fallback: model IDs**

Client-side refusal fallback, the beta Claude SDK middleware for retrying refused requests, supports twelve models:

| Family | Model IDs |
| --- | --- |
| Haiku | `claude-haiku-5-5` |
| Sonnet | `claude-sonnet-5-5`, `claude-sonnet-5-6` |
| Opus | `claude-opus-5`, `claude-opus-5-5`, `claude-opus-5-6` |
| Fable | `claude-fable-5`, `claude-fable-5-1`, `claude-fable-5-2` |
| Mythos | `claude-mythos-5`, `claude-mythos-5-1`, `claude-mythos-5-2` |